Nothing caps how much an agent's files can grow when self-hosted Claude Managed Agents runs on Docker Compose, so many sessions producing build artifacts can use up the disk. A full disk stops the database, because the database and the session volumes share it. The session volumes are the per-session storage behind each agent's working directory. Monitor free space on that shared disk and free some before it is exhausted, but never with `docker volume prune --all`, which deletes the files of live sessions between turns.